**Can I restrict our proxy to TLS 1.3 only for the Claude certificate change?**

*I administer the proxy that our apps use to reach `api.anthropic.com`. It failed the P-384 check with `wrong curve`. My plan: enable TLS 1.3 on the listener and disable everything older to tidy up.*

Two parts of that plan need adjusting. First, the fix goes on the outgoing connections of a proxy or gateway, so configure that side rather than the listener. Either fix works there: TLS 1.3, which is recommended, or the P-384 curve, `secp384r1`.

Second, skip the cleanup. Keep your existing TLS versions and curves enabled, because turning them off can break connections. After the change, request `https://code.claude.com/docs` through the proxy with your usual Claude API client settings to confirm that the handshake succeeds.